### `Unable to connect to API` followed by a code in Claude Code

`Unable to connect to API` with a code in parentheses is what Claude Code prints for a connection error code it doesn't recognize. Recognized codes get a descriptive message, and one message can pair with more than one code: `Connection refused` can show `ConnectionRefused` or `ECONNREFUSED`, while `Can't reach the API server` can show `ENOTFOUND` or `FailedToOpenSocket`. Before v2.1.227, each of the coded messages used the generic wording, for example:

```text
Unable to connect to API (ECONNREFUSED)
```